**New to Claude here. Do I need a different Haiku 5.5 model string for each cloud, and which one is the "pinned" version?**

On most platforms a single string does the job. `claude-haiku-5-5` identifies Claude Haiku 5.5 on all of these:

- the Claude API
- Claude Platform on AWS
- Microsoft Foundry
- Claude Models on Google Cloud (Anthropic managed)
- Claude Models on Google Cloud (Google managed)

You don't have to choose between a pinned name and a short name. `claude-haiku-5-5` is a fixed model ID: it carries no date suffix, and no separate alias exists for it.

Amazon Bedrock is the exception, because its IDs have prefixes. The `bedrock-mantle` endpoint takes `anthropic.claude-haiku-5-5`, and `bedrock-runtime` takes `global.anthropic.claude-haiku-5-5`.